**A typed spend limit that didn't save after clicking away**

An admin who types a new amount and then clicks elsewhere has not saved it. Pressing Enter or the Save button is required. That rule took effect with the Claude Code 2.1.292 release (October 6, 2026), and it covered two fields: the default and the organization-wide spend limit boxes on the spend limits page of Claude Tag admin settings.